**Telling skipped plugins from warned plugins in a validation report**

Plugins that a synchronization would skip and plugins that merely have warnings are listed separately when a Claude Enterprise organization validates marketplace content with the Plugins API. Skipped ones each appear as `{name, error, error_code}` in `plugin_errors`. Warned ones each appear in `plugin_warnings` in this shape:

```json
{
  "name": "release-notes",
  "warnings": [
    {
      "message": "plugin.json has unrecognized top-level keys: owners",
      "error_code": "marketplace_sync_plugin_unrecognized_keys"
    }
  ]
}
```

Only the first list affects the verdict. A well-formed `marketplace.json` with no skipped plugins passes regardless of warnings, and that pass is shown as `true` in the field `valid`.